**`SandboxTemplate` not matched during `helm upgrade`**

`SandboxTemplate` is the kind named in the failure `no matches for kind "SandboxTemplate"`, which `helm upgrade` returns for the sandbox chart of self-hosted Claude Managed Agents. The cause is timing: GKE removed the `v1alpha1` Agent Sandbox API before this environment was switched to `v1beta1`. Reinstalling the chart resolves it. Hold off until the cluster has stopped listing `v1alpha1`, meet the requirements of the `v1beta1` move, and practice on a staging cluster if you can.